Moving a code-writing agent from the Claude API to Claude Platform on AWS does not cost it the ability to see large tool inputs arrive piece by piece. The same holds for a move to Claude Models on Google Cloud (Anthropic managed), Vertex AI or Microsoft Foundry, whichever model is used. The tool-definition field responsible, `eager_input_streaming`, is available on each of them, and on Amazon Bedrock as well, apart from some older Bedrock deployments that have answered it with a 400. A rejection is also possible when requests pass through a proxy or gateway before reaching the API.